Teams that reach Claude through Microsoft Foundry, Claude Platform on AWS, or the Claude API directly can all use the newest API version. The same holds for both Google Cloud offerings, the Anthropic managed and the Google managed forms of Claude Models on Google Cloud. The version available across these five is `2026-10-21`. Amazon Bedrock is a separate case, where that version is limited to Claude 4.7 and later models.